Findings come first from code alone: a sweep with zero model involvement, `scripts/screen.js`, produces `referrals.detect.json`. Narrative comes last, with one agent per provider writing the account for investigators and with new leads sought out and put through adversarial verification. These are the Detect and Synthesize stages, with Adjudicate between them, in the three-stage workflow of Anthropic's `fraud-detection` skill for Medicare and Medicaid claims in anthropics/healthcare.